Nothing renews an OAuth token after it has been copied into an environment variable such as `ANTHROPIC_AUTH_TOKEN`. Since tokens from an `ant` CLI login to the Claude API are short-lived, a script that keeps going long enough will be left holding an expired one unless it fetches another in time. The remedy is to call the printing command again ahead of expiry, because that command performs the refresh itself when one is due:

```sh
ant auth print-credentials --env
```